Devon, a data engineer, has just connected his repository's `AGENTS.md` to Claude Code by creating a `CLAUDE.md` that contains `@AGENTS.md`. He's been testing the setup by asking Claude trick questions about the team's naming rules, which leaves him unsure whether the file actually loaded.

Claude Code offers a direct check. In the next session, Devon runs:

```text
/context all
```

He then looks under **Memory files** and confirms that `CLAUDE.md` is listed. The entry to look for is `CLAUDE.md`, since that is the file carrying the shared instructions into the session. The same verification applies if he had chosen the other way of sharing the file, a symlink created with `ln -s AGENTS.md CLAUDE.md`.